**Q: Local PDF, Python, Claude API. How do I turn the file into something I can put in the request?**

Open the file in binary mode (`"rb"`), read the bytes, base64-encode them, and decode the result to a UTF-8 string. Base64 represents binary data as text, and that string is what Claude's Messages API takes as the PDF's data.

```python
import base64

with open("file.pdf", "rb") as pdf_file:
    base64_string = base64.b64encode(pdf_file.read()).decode("utf-8")
```

The string then goes in the `data` field of a `document` content block in your user message:

```python
{
    "type": "document",
    "source": {
        "type": "base64",
        "media_type": "application/pdf",
        "data": base64_string,
    },
}
```

The same steps work for a PDF of charts and for a multi-page slide deck downloaded as a PDF.